**I just want Claude to tidy up a MySQL query and answer a few questions about an Excel sheet. Do I have to sign up or pay for Supersql first?**

No. The Claude marketplace listing for the Supersql plugin says that both of those jobs are free and need no account. Inside Claude, the plugin lets you check, fix, convert and explain SQL written for Postgres, MySQL and SQLite. It also lets you ask questions of a CSV, Excel, Parquet or SQLite file. Your MySQL query and your Excel sheet both fall within that list. Working on your own databases is a different matter: for that, the listing says you need the Supersql app on your Mac.